**I have a code-analyzer agent in my SDK code and another in a markdown file. I thought the file would take priority, but my file changes do nothing.**

The priority runs the other way. In the Claude Agent SDK, an agent passed to `query()` through `agents` overrides a filesystem-based agent of the same name. This TypeScript option shadows a file-based agent named `code-analyzer`:

```typescript
options: {
  agents: {
    "code-analyzer": {
      description: "Static code analysis and architecture review",
      prompt: "You are a code architecture analyst.",
      tools: ["Read", "Grep", "Glob"]
    }
  }
}
```

That name clash can make a definition in `.claude/agents/` look as though it never loaded. To use the file version, drop the programmatic entry or give the two agents different names.